**My OpenAI Agents SDK app passes work between agents with `handoffs=[...]`. I didn't spot handoffs among the main `ClaudeAgentOptions` mappings, so I figured the Claude Agent SDK is single-agent only. Is it?**

It isn't. The Claude Agent SDK's equivalent of `handoffs=[...]` is a pair: `AgentDefinition` plus the Agent tool. `AgentDefinition` is the class used for subagents, and it is also where subagent names go. That differs from the main agent's `ClaudeAgentOptions`, which is a config value for model, tools and system prompt and needs no name. When you port a Python app that relies on handoffs, plan to use `AgentDefinition` and the Agent tool together.